A skeptical product manager asks a colleague for one case where giving an AI agent a broad goal, instead of a ticket, produced something useful.

Anthropic's article "Building effective human-agent teams" (June 24, 2026) reports such a case. An internal tools team had a north star, the article's term for an ambitious, wide-reaching goal that humans set, to "make product onboarding more helpful." An agent on that team proactively recommended copy revisions to the error messages in the onboarding flow. According to Anthropic, the changes measurably increased onboarding success the following week. The article uses the example to illustrate its third lesson: humans write down the goal, share it with their agents, and choose which agents may propose new work. It says a clear north star gives agents a consistent direction and meaningful opportunities to support the team proactively.